**`/fast on` works in the terminal but is refused elsewhere**

A Claude Code user may turn on fast mode without trouble in an interactive terminal session, then run `/fast on` in another kind of session and get "Fast mode has been disabled by your organization". The wording matches what appears when fast mode is off for the whole organization, but this pattern points to a different cause. The organization's managed settings require per-session opt-in by setting `fastModePerSessionOptIn: true`.